**`products` update entry**

The `products` entry of an `environment_updated` activity in the Claude Compliance API means that the products that may start new sessions in the environment were set, or may have been set where the outcome of a failed change is not known. Its optional `current_products` array names the products allowed after the change, such as `claude_tag`, and is empty when every product may start sessions. The earlier list is not recorded.

```json
{
  "type": "products",
  "current_products": ["claude_tag"]
}
```